**Body parameters of Add Workspace To Service Account**

Add Workspace To Service Account, a beta organization method of the Claude API, takes two parameters in its JSON request body. `workspace_id` is a string containing the tagged ID of the workspace that the service account joins. `workspace_role` is the role assigned to the service account in that workspace.

```json
{
  "workspace_id": "workspace_id",
  "workspace_role": "workspace_admin"
}
```

The service account itself is identified in the URL, `POST /v1/organizations/service_accounts/{service_account_id}/workspaces`.